**Claude Opus 4.8: limits and defaults**

Anthropic launched Claude Opus 4.8, model ID `claude-opus-4-8`, on May 28, 2026. Its context window, the amount of text the model can work with in a request, is 1M tokens by default on four platforms: the Claude API, Amazon Bedrock, Google Cloud, and Microsoft Foundry. Output is capped at 128k tokens.

The tools and platform features match those of Claude Opus 4.7. Task budgets, the advisor tool, and computer use all support Claude Opus 4.8, and both models accept high-resolution images of up to 2,576 pixels on the long edge.

One restriction also carries over. A request to Claude Opus 4.8 that sets `temperature`, `top_p`, or `top_k` to a non-default value gets a 400 error, exactly as it would on Claude Opus 4.7. Code that already respects this rule for Claude Opus 4.7 respects it for the newer model.

The effort parameter defaults to `high` on Claude Opus 4.8 on every surface, Claude Code and the Messages API included.

Two points differ from Claude Opus 4.7:

| Area | Claude Opus 4.8 | Compared with Claude Opus 4.7 |
|---|---|---|
| Adaptive thinking (when enabled) | Reasons only when a turn needs it | Fewer wasted thinking tokens at the same effort level |
| Prompt caching | Shortest cacheable prompt is 1,024 tokens | Lower minimum |

The caching change means some prompts that were too short to cache on Claude Opus 4.7 qualify on Claude Opus 4.8, provided they reach 1,024 tokens.